A coding agent on Claude Fable 5.2 behaves well in short sessions, but every session that runs for hours loses earlier reasoning. The harness drops the oldest turns as the transcript grows and rewrites a pinned architecture note on each request.

These are tier 3 causes, the recurring kind, under the Claude API's preserved thinking check, which requires content before a `thinking` block to match what produced it. Tier 3 has four members:

- tail-kept compaction, where recent turns are kept while older ones are summarized
- background compaction, where a second request writes the summary while the session continues and the summary is then swapped in
- rolling truncation
- a pinned document rewritten every turn

This agent has the last two. They recur on every conversation that reaches them, so the developer measures the drops first and then decides what to change.